Among the endpoint-specific errors of Create Workspace in the Claude API, a single one uses HTTP status 403, and its code is `sandbox_egress_restricted`. Status 400 is shared by several codes on `POST /v1/organizations/workspaces`, so a client tells them apart by reading `error.details.error_code` in the body. One of those 400 codes is `user_profile_not_found`.